**My colleague's request to a self-hosted environment carries an extra header that mine lacks. What is it for, and can I skip it?**

Keep it. Self-hosted sandboxes in Claude Managed Agents, which run an agent's tool calls on infrastructure you control, are in beta on every model, and they require this beta header:

```text
managed-agents-2026-04-01
```

A beta header is how you opt in to experimental features and new model capabilities ahead of their arrival in the standard API. No model is exempt: an agent on `claude-sonnet-5-5` and one on `claude-haiku-5-5` both use the feature as a beta, and both need `managed-agents-2026-04-01`. Add the value to your own requests so that they match your colleague's.